`tunnel_certificate_added` is the Compliance API activity recorded when a certificate authority (CA) is added to a Claude Enterprise MCP tunnel. Its counterpart, `tunnel_certificate_revoked`, is recorded when a CA is revoked. An organization that has the Compliance API turned on should set alerts on both activities, since Anthropic sends no email about CA changes. These alerts supplement scheduled checks of the tunnel's CAs and do not replace them.